**Troubleshooting adapted materials from Claude Opus 5.5 in Claude Cowork**

These entries apply when Opus 5.5 has turned a photographed or scanned textbook page into a slide deck and handouts at several reading levels.

**A box or sidebar from the page is missing.** Claude maps the materials to the standard you named, so some parts of a page may be left out. In Claude Academy's plate tectonics example, the textbook's "Careers in Geology" box was left out of all versions because it wasn't part of that standard.

**The redrawn diagram has less detail than the original.** In the same example, Claude's simplified redraw showed three labeled boundary types. The original's small inset map was dropped because it didn't reproduce clearly enough to include.

**Checking each file against the page takes too long.** Add a line to the prompt asking Claude to list what it changed and what it left out. Do this whenever Claude is rewriting, simplifying or adapting material you gave it. The list becomes the thing you review: you check Claude's decisions, such as a simplified term or an omitted box, without a side-by-side comparison of every output and the original.

**The slides lead with the wrong idea.** Ask for the reorder in a follow-up prompt, and state the slide count if it should stay the same:

```
Rebuild the slide deck so it opens with the surface results (mountains, trenches, earthquakes) and gets to boundary types second. Keep it to 9 slides.
```

The file output stays complete on the rebuild.